Claude Haiku 5.5 has a known weakness when thinking is off, which on this model means `{"type": "disabled"}` at `high` effort or lower: in a request that asks for JSON output and also offers the developer's own tools, it can skip a tool call that it needs. For that combination of JSON output and custom tools, the Claude API request should use adaptive thinking:

```json
"thinking": {"type": "adaptive"}
```

Omitting the `thinking` field has the same effect.